`filesystem_policy`, `landlock` and `process` are parts of an NVIDIA OpenShell policy that no command can change on a sandbox that has already started. In the OpenShell quickstart for Claude Managed Agents, `openshell policy update` handles network rules only. Different values for these three settings come from editing `policy.yaml` and creating a new session, which gets a new sandbox built from the edited file.